Picture a chat app where every user's uploads go through one workspace on the Claude API. If the server lets a browser submit an arbitrary file ID and places it in a Messages request, that request can reference someone else's document. The cause is workspace scoping in the Claude Files API: each file belongs to the workspace it was uploaded in and is open to any request there. Reject file IDs that come from untrusted sources, and keep files that must stay separate in their own workspace.